**My impression is that Rocket.new already has over a million users. Is that right, and what did they gain compared with other AI tools?**

Yes, that matches Anthropic's case study on Rocket, which reported that more than a million users had built websites on the platform. Rocket is the Claude-based service that turns a single natural language prompt into a multi-page website. On the comparison with other tools, the case study says that some users had spent 10 or more hours iterating with other AI tools just to reach a passable result, and those users found they could get there in one prompt on Rocket. The million-user count reflects the time when the case study was published.